**Exact request arguments for the non-PTC baseline in the Claude Cookbook's programmatic tool calling tutorial?**

Every pass through the traditional tool calling loop in that tutorial (published November 24, 2025) sends the same call with the Anthropic Python SDK:

```python
MODEL = "claude-sonnet-4-6"

response = client.beta.messages.create(
    model=MODEL,
    max_tokens=4000,
    tools=tools,
    messages=messages,
    betas=["advanced-tool-use-2025-11-20"],
)
```

The model is `claude-sonnet-4-6` and `max_tokens` is 4000. The `tools` argument is the list of tool definitions for a mock expense API: `get_team_members`, `get_expenses` and `get_custom_budget`. The `messages` argument is the conversation so far, which grows as the application appends assistant responses and tool results. The request goes through the beta method `client.beta.messages.create` with the `advanced-tool-use-2025-11-20` beta. The tutorial requires Python 3.11 or higher and SDK version 0.72 or later.